After moving files through her home folder, a dairy cooperative's developer finds that the certificate and key on the new machine belong to her own login, and a second copy still sits where she staged them. The machine will share the load of Claude's calls to milk-collection tools.

An added Docker Compose host for a Claude Enterprise MCP tunnel uses specific owners and modes. The `data` directory is created like this:

```bash
sudo install -d -m 0700 -o 65532 -g 65532 data
```

Both TLS files, `data/tls.crt` and `data/tls.key`, get owner `65532` and mode `0600`, and she deletes the staged transfer copy. The host's connect token goes in `data/connect-token`, installed with mode `0400` and with owner and group `65532`. Listing it with `sudo ls -l data/connect-token` should show the current time and a size above zero.